A customer asks about data retention, and you need the actual policy instead of a recollection of it. In the Slack channel where that question surfaced, send `@Claude what's our policy on data retention, and which doc says so?` to Claude Tag. Since the prompt asks for the doc, you can open that doc and verify the reply yourself. For Claude to search the place the policy is stored, such as Confluence, the channel must be connected to it.